**Q: I just saved "Export and import between computers" as on in the Claude for Government admin portal. I figure I now have to push an updated profile through device management so the Claude Desktop installs notice. Right?**

No push is needed. Claude Desktop checks for changes at launch and also while it runs, so it picks up the setting without anything being sent to devices from your side. You can see the effect in a member's Claude Desktop: the Import and export page, which has no Export button while the setting is off, shows the button once the setting is on.